**NumbersGame MCP: reading and writing a ledger from Claude**

NumbersGame MCP is a listing in the Claude marketplace on claude.com. It lets a user query and update two accounting systems, QuickBooks Online and Xero, from Claude, and its stated scope is invoices, bills, reports and reconciliations. The listing, which also calls the product Numbers Game, says that it connects the books to Claude so that a user can ask questions about a client's ledger and act on the answers in the same conversation. Its abilities fall into reading and writing.

*Reading by report.* NumbersGame MCP pulls the standard financials: the P&L (profit and loss statement), balance sheet, cash flow, trial balance, general ledger, AR and AP aging (accounts receivable and accounts payable, grouped by how long they have been outstanding) and transaction lists. A total in a report is not a dead end, because the user can drill from it straight into the transactions behind it.

*Reading by search.* Individual records can also be found directly. Searchable types are invoices, bills, journal entries, purchases, deposits, customers, vendors, items and accounts. The search works on any field that the ledger will filter on, so the ledger determines which fields are available.

*Writing.* NumbersGame MCP also writes back to the books. It creates and updates eight kinds of record: invoices, bills, payments, journal entries, credit memos, estimates, purchase orders and sales receipts. Writing is what allows a question and the resulting change to happen in one conversation: a user who finds through a search that a bill is missing can ask for it to be created without leaving Claude.